Most requests to a franchise restaurant's menu assistant are small, but once a season someone asks it to check all three hundred location menus against the new recipes. The developer wants the Claude Managed Agents agent to split up only the big jobs, and wants a status display while it works.

Dynamic workflows, in beta since October 9, 2026 with the `managed-agents-2026-04-01` beta header, cover both needs once enabled on the agent. The agent itself writes the workflow, a program that runs many agents in phases and combines what they return. The server executes it in the background as a workflow run.

Guidance on timing goes in the agent's system prompt, for example "Start a workflow run when a request covers more than twenty menus." The status display listens for `workflow_run.*` events on the session's event stream.